**Can I count on the sandbox still being there in two months?**

*I'd like to come back to a Claude Managed Agents session about eight weeks from now and find the sandbox as the agent left it. Since history sticks around until I delete it, the sandbox does too, I assume?*

No, the two follow different rules. In Claude Managed Agents (beta), sandbox state is kept for 30 days, and the count begins when the sandbox is created. A sandbox created today is well outside that period eight weeks from now.

Session history is the part that has no fixed window: it is kept until you delete the session, and archiving keeps it as well. Schedule any work that depends on sandbox state within 30 days of the sandbox's creation.